**Correct answer, no step-by-step account**

An evaluation task can be scored as correct even though its report entry carries no description of how the agent got there. This happened with the sphere surface-area problem: the Actual Response `304.65` matched the Ground Truth Response, the Correct mark was ✅, and the comments on the calculator tool appeared under Feedback as usual. Only the explanation of steps was absent. The sample report in the Claude Cookbook's "Tool evaluation" Python notebook, published September 10, 2025, showed this case as the text "N/A" under Summary.